**Reaching an internal GitHub Enterprise Server host from Claude Code's pre-session flows**

Before a Claude Code session starts, hosted flows such as the repository picker and the branch or ref resolver may need a GitHub Enterprise Server host that only your internal network can route to. For self-hosted environments, which Team and Enterprise plans have in public beta, the piece designed for this case is a persistent WebSocket that the orchestrator (the process that starts runners as sessions queue) holds to Anthropic's control plane. It is called the SCM connector. You can't use it, because it isn't available, and its `--scm-connector-*` flags should be left unset.